**S&P Global lookups are forgiving, right? I figured "Character AI" and "Character.ai" would land on the same company.**

They may not. According to the funding-digest skill in the S&P Global plugin (anthropics/financial-services repository), identifier resolution, meaning the matching of a name to a company record, is forgiving about capitalization only: "openai" equals "OpenAI". Spelling and punctuation are handled strictly, so "Character AI" may fail where "Character.ai" succeeds. When in doubt, the skill says to use the `company_id`, a value in a form like `C_1829047235`, which it describes as guaranteed to resolve.